An engineer building a desktop app for online chess coaching wants a side panel listing everyone in the call, with the coach shown apart from the others. He needs to find out who is present and which person is the local one.

The Zoom Video SDK for Windows arranges its objects as a tree of singletons that an app navigates. The "SDK Architecture Pattern" guide in the partner-built Zoom plugin (anthropics/knowledge-work-plugins) puts the session at Level 2 and the users at Level 3:

```cpp
// Level 2: Session
IZoomVideoSDKSession* session = sdk->getSessionInfo();

// Level 3: Users
IZoomVideoSDKUser* myself = session->getMyself();
IVideoSDKVector<IZoomVideoSDKUser*>* remoteUsers = session->getRemoteUsers();
```

Here `sdk` is the root object from `CreateZoomVideoSDKObj()`. `getMyself()` returns the local user as an `IZoomVideoSDKUser`, and `getRemoteUsers()` returns a vector of pointers to the other users, which fills the rest of his panel.